**We have Go and Python workers, some launched with `docker run` and some under an orchestrator. Can one shutdown timeout cover them, and where do I set it?**

The recommended number differs for Python. Docker's default is to send SIGKILL 10 seconds after the stop signal, and a Claude Managed Agents (beta) self-hosted worker should get longer, since it has to end an in-flight tool call and upload changed files to a memory store. Use 60 seconds for the Go worker and 210 seconds for the Python one:

```bash
docker run --stop-timeout 60 <go-worker-image>
docker run --stop-timeout 210 <python-worker-image>
```

For the workers under an orchestrator, put the same figures into its termination grace period: 60 seconds, or 210 for Python. A worker killed before its teardown runs loses any memory edits that had not synced.